`end_turn` and `tool_use` are the two `stop_reason` values that matter for Claude structured outputs, the Claude API feature that constrains output to a JSON schema. `end_turn` is the signal to parse JSON output. `tool_use` is the signal to parse the input of a strict tool, meaning a tool marked `strict: true`, and to run it. Under any other stop reason, the output might not match the schema. This Python check guards a JSON output whose schema has a `name` property, where `response` comes from `client.messages.create`:

```python
if response.stop_reason == "end_turn":
    texts = [block.text for block in response.content if block.type == "text"]
    print(json.loads(texts[-1])["name"])
else:
    print(f"No usable output: {response.stop_reason}")
```